Property agents using a listing-writing tool choose a model from a dropdown, and the tool adds brokerage style rules once a draft is under way. The developer, who deploys on Claude Platform on AWS, needs the dropdown to offer only models that accept such late rules.

Those rules belong in mid-conversation system messages, which are `role: "system"` entries appended to `messages`. They are applied as system instructions and keep the earlier cached prefix readable. Ten models support them on Claude Platform on AWS:

| Family | Supported models |
| --- | --- |
| Fable | Claude Fable 5.2, Claude Fable 5.1, Claude Fable 5 |
| Opus | Claude Opus 5.6, Claude Opus 5.5, Claude Opus 5, Claude Opus 4.8 |
| Sonnet | Claude Sonnet 5.6, Claude Sonnet 5.5 |
| Haiku | Claude Haiku 5.5 |

No Claude Mythos model is listed for this feature on Claude Platform on AWS, so the dropdown leaves that family out.